**Sorry if this is basic. cloudflared wants a token for my MCP tunnel and I'm clicking around the Claude Console without finding a "generate token" button. Help?**

The control you want is a small icon. For MCP tunnels on Claude Platform (research preview) installed without programmatic access, get the token in three moves:

1. Open the tunnel's detail page in the Claude Console.
2. Click the eye icon beside **Token**. That click fetches the tunnel token.
3. Click the copy icon to copy it.

Then set it in the shell where you'll run Docker Compose, replacing the placeholder with what you copied:

```bash
export TUNNEL_TOKEN='eyJ...'
```

The compose file passes that variable to the `cloudflared` container when you run `docker compose up -d`.